**Where the authoritative rules for MCP Events live**

A developer who needs binding requirements for event subscriptions in the Model Context Protocol (MCP) should read the current specification and its changelog. The accepted proposal behind the Events extension is a snapshot: it records the design at the time of acceptance and is not updated when the protocol changes later. That proposal is SEP-3415, which was created on 2026-10-05 and carries the status Final.